# Lab: A Progress Printer for Workflow Runs (Python SDK)

Goal: print a line for each phase of a workflow run in Claude Managed Agents (beta, header `managed-agents-2026-04-01`) and exit once the work is complete. A workflow run executes a program that the agent wrote to direct many agents, and phases are its named stages. You need a `client` and the `session_id` of a session whose agent has dynamic workflows on.

```python
open_runs = {}
phase_names = {}

with client.beta.sessions.events.stream(session_id) as stream:
    client.beta.sessions.events.send(
        session_id,
        events=[{
            "type": "user.message",
            "content": [{"type": "text", "text": "Summarize every report in /reports."}],
        }],
    )
    for event in stream:
        match event.type:
            case "workflow_run.created":
                open_runs[event.workflow_run_id] = event.name
                for phase in event.phases:
                    phase_names[event.workflow_run_id, phase.id] = phase.name
            case "workflow_run.phase_started":
                phase_id = event.workflow_run_phase_id
                print(phase_names.get((event.workflow_run_id, phase_id), phase_id))
            case "workflow_run.status_ended":
                name = open_runs.pop(event.workflow_run_id, event.workflow_run_id)
                print(name, event.result.type)
            case "session.status_idle":
                reason = event.stop_reason.type
                if reason == "end_turn":
                    if not open_runs:
                        break
                elif reason != "requires_action":
                    print(f"Session idle: {reason}")
                    break
            case "session.status_terminated":
                break
```

**Points to notice**

- The `send` call sits inside the `with` block, so the stream is open before the message goes out.
- Phase names are keyed by run ID and phase ID. The lookup prints the raw ID when no name matches, because a phase event's ID isn't guaranteed to be in `phases`.
- `event.result.type` says how a run ended.
- An idle event proves nothing alone. Completion needs an end event for every run seen, followed by an `end_turn` idle that your own request, such as an interrupt, didn't cause.

**Exercise**

The printer waits on `requires_action` but answers no tool calls, so add that branch. Then replace the generic exit with real handling for `budget_reached`, `refusal` and `retries_exhausted`. On the last of these, this loop quits even when the server is about to start a new turn on its own.